For work where you want Opus to design the approach and Sonnet to write the code, Claude Code can make the handoff without manual model changes: `opus` handles reasoning and architecture while you are in plan mode, and `sonnet` takes over for implementation once execution begins. There is a size limit to remember. After the conversation passes 200K tokens, planning also falls to `sonnet` until you run `/compact`. The alias that provides this hybrid behavior is `opusplan`.